Long responses shrink the window for a cache hit on the Claude API. Take a request that starts at 10:00 and finishes generating at 10:04. If it wrote or read a 5-minute prompt cache entry, that entry expires at about 10:05, so the follow-up has about one minute to begin. The reason is how the entry's TTL (time-to-live) is measured: from the start of the writing or reading request, with generation time included.